**How to draft first-day network rules for self-hosted Claude Managed Agents**

Start with access: your Anthropic account team handles requests for self-hosted Claude Managed Agents, and the access applies to a Claude Console organization. Once you have it, write three rule sets, one for each source of outbound traffic.

**Rule set 1: the server.** It connects only to known kinds of destination. Begin with the database and the inference provider, the service that answers model calls. Next add the integration hosts:

- MCP servers that you allow
- Git hosts that you allow, for the repositories that sessions use
- OAuth authorization servers that you list for workload authorization grants
- token endpoints, on hosts in `mcp.allowed_hostnames` only, whether they refresh `mcp_oauth` vault credentials or are named by those authorization servers

Finish with the destinations that exist only in some deployments. These are the issuer of the model-call credential (if a service issues it), a cloud provider's model-listing service (if separate), an OpenTelemetry collector, single sign-on identity providers, a secret manager or key management service with the services that issue its credential, and any other service you configure the server to call.

**Rule set 2: the egress gateway, if you run it.** Its destinations are the hosts you list for it. It sends those hosts the credential values you store for them.

**Rule set 3: the workers.** These programs run the agent's shell and file tools. Their reach is whatever you allow their container, VM, or other sandbox, so decide it separately from the server's rules.

To verify rule set 1, compare its hosts with your egress proxy or firewall log and investigate any other host that the server contacted.